One tool catalog serves two jobs at an animal rescue charity. A live chat for volunteers shows replies as they are generated, and a weekly bulk job processes thousands of donation notes. Assuming that on-demand tool lookup suits only ordinary one-off calls, the developer has been hand-picking a short tool list for each job.

The hand-picked lists are unnecessary. The tool search tool, which lets Claude find and load tools marked `defer_loading: true`, works with streaming and can also be included in Message Batches API requests. Both jobs can use a `tools` array with the deferred definitions and the non-deferred search tool:

```json
{
  "type": "tool_search_tool_regex_20251119",
  "name": "tool_search_tool_regex"
}
```

In the live chat, search events come as part of the stream: a `server_tool_use` block, a pause while the search runs, and then a `tool_search_tool_result` block.